**Q: MDM sets `sshTransport` to `builtin`. The Admin Console doesn't mention the key at all, so the MDM value should carry through. Correct?**

No. In Claude Desktop on 3P, a bootstrap server (a server that delivers configuration to the app) or the Admin Console overrides device management's value for `sshTransport` even when it leaves the key out. Your `builtin` setting in MDM is therefore overridden by a console configuration that never mentions it.

`sshTransport`, available since version 1.52386.0, chooses whether Code connects over SSH with the device's OpenSSH program or the app's built-in library. Set it everywhere you manage settings. In your case, that means adding `builtin` to the Admin Console configuration as well as keeping it in the MDM profile.